**`claude-tag` and `claude_tag`: two spellings of one product value**

`claude-tag`, with a hyphen, is the `product` value that the legacy Claude Enterprise usage and cost reports give to Claude Tag usage. The beta Usage and Cost Analytics API labels the same usage `claude_tag`, with an underscore. On the request side the newer API is lenient: its `products[]` filter takes either form. Response rows, however, show `product: "claude_tag"`.